A developer's research assistant calls tools for dozens of turns, and the conversation keeps getting longer. He wrote his own routine that trims old turns, but he would like to replace it with something built in.

Compaction is the feature to evaluate, and the Anthropic C# SDK added support for it in two steps. Version 12.48.0 (2026-09-15) added a `compaction` parameter and signed compaction blocks, both in beta. Three days later, version 12.49.0 (2026-09-18) added the method `CompactBeforeNextTurn()` to the tool runner, the SDK's helper for conversations that use tools. Because his assistant is built on the tool runner, 12.49.0 is the first version that gives him that method. He should keep in mind that the `compaction` parameter and the signed blocks were released as beta.